The head of operations at a small logistics company is asked by her board whether any small firm has gotten most of its people to use an AI tool day to day, and what came of it. Anthropic's case study on Section, an AI workforce transformation company, gives two figures she can cite. It reports that 82% of Section's team members used Claude, set against a 5% benchmark for the overall workforce. It also reports that 50% of the team achieved productivity gains of at least 10%. She should state the second number carefully: half the team gained 10% or more, which is different from the whole team becoming 50% more productive.